The Beta Services section of the Service Specific Terms applies to resuming Claude turns with a token, alongside the customer's agreement with Anthropic (the Commercial Terms of Service, for example). Google Cloud customers can use the capability in either the Google managed or Anthropic managed form of Claude Models. It is also on Microsoft Foundry, the Claude API, Claude Platform on AWS, and Amazon Bedrock except AWS GovCloud. Each of these, cloud platforms included, needs the header `resumption-2026-10-08`, which enables the Resumable Messages beta.